`client.Beta.Messages.New` is the Claude Go SDK method to call when a Go struct serves as the schema for structured outputs, the feature that makes Claude's response follow a schema. The reason is that passing a struct as the schema is in beta in Go. Its stable counterpart, `client.Messages.New`, also supports structured outputs, but there you pass a raw JSON schema. The beta request carries the struct like this, with `contact` being a struct variable:

```go
OutputConfig: anthropic.BetaOutputConfigParam{
	Format: anthropic.BetaJSONOutputFormatParam{Schema: &contact},
},
```